Two request paths share one helper function in a screenplay-analysis product. The newer path turns on a beta that lets a single Claude reply stretch over multiple requests, and the developer asks whether the helper's existing retry and continuation logic can serve both.

It cannot for every case. The beta is Resumable Messages on the Claude Messages API, under which one turn can span several requests. When a request enables it, five `stop_reason` values must be handled with the Resumable Messages procedure instead of the standard steps:

- `max_tokens`
- `tool_use`
- `pause_turn`
- `refusal`
- `model_context_window_exceeded`

The helper therefore needs to know whether the request enabled the feature and branch on that. The older path keeps the usual handling, such as sending assistant content back on `pause_turn`. The newer path should also expect `server_timeout` (beta), which calls for resuming the turn if `stop_details.resumption` has the type `available`.